Consider an agent whose model ID comes from configuration and whose `tools` include this entry:

```json
{ "type": "wait_20261101", "name": "wait" }
```

If someone sets a model older than Claude Opus 4.8, the Messages API rejects the request with a 400 error. A `tool_result` with `status: "running"`, or a later result for an already answered call, fails the same way. All three are parts of async tools. On the Claude API, the agent can test the configured model first, including one newer than the documented list, by reading `capabilities.async_tools.supported` from the Models API.